**Why Anthropic reviews its policies and terms**

Anthropic reviews its policies and terms, and its stated reason is to make sure that it provides the highest level of protection and clarity for its users. The company gave this explanation when it described the changes to its Consumer Terms of Service that took effect on May 1, 2024, which clarified paying for and managing subscriptions purchased via an app.